**Fewer tokens per task, by an unknown amount**

A more capable Claude tier tends to spend fewer tokens on the same task, which can offset its higher token prices in a cost-reduction search. How many fewer is not a portable number. A saving seen for one pair of models in one regime may differ for another pair or another kind of workload, and each measurement to date came from a single draw. The cost-plausibility screen accordingly treats this token economy as evidence of direction and not of magnitude.